Does a Messages API request need a dedicated switch before Claude Opus 5.6 can reason between tool calls? It does not, because that behavior belongs to adaptive thinking and is on by default. Its name is interleaved thinking. The default does not cover two older models, Claude Haiku 4.5 and Claude Opus 4.5, which need both a beta and extended thinking, a deprecated feature.